**I cloned the Claude Code repo and want to play with the diff mod. What's the quickest way to see it working?**

Start Claude Code with the `--plugin-dir` flag pointed at the folder that holds the `diff` mod:

```sh
claude --plugin-dir /path/to/diff
```

Once the session is running, type `/diff` inside a git repository that has a modified file. The `diff` mod is a Claude Code plugin that opens the session's uncommitted changes in a pane beside the transcript, one row per changed file with each file's hunks beneath, so the modified file gives the pane something to list. Typing `/diff` a second time closes the pane again. Replace `/path/to/diff` with the mod folder's actual location.